Two inspectors follow the same written instructions for finding their agency's Claude add-ons. One sees the offerings right away. The other, on a field laptop with an older app, sees no such list.

The difference comes from the version of Claude Desktop. In Claude for Government, administrators provide plugins, which are packages that add skills, slash commands, and other capabilities. On current versions they are listed on the **Plugins** page itself. Older versions take extra steps:

- Earlier than 19.9903.0: select **Discover** on that page to see the administrators' plugins.
- Earlier than 18.35363.0: also select the **Organization** tab in **Discover**.
- Earlier than 2.2553.0: **Discover** is called **Browse**.

On versions earlier than 18.57950.0, the sidebar item itself is **Customize**. The second inspector should check his version number and follow the lines that apply to it.